**Q: What does `ownedSession()` do in the road trip planner quickstart, and why bother validating an ID that the app set in its own cookie?**

The cookie value arrives from the browser, and the server turns it into an API path parameter. The server's Anthropic credentials can see every Claude Managed Agents session in the workspace, so an unchecked ID could point at a session that has nothing to do with this app.

`ownedSession()`, in `src/lib/client.ts` of `managed-agents/roadtrip-planner` (anthropics/claude-quickstarts), closes that gap. It accepts a session ID only when three conditions hold: the ID resolves, the session was created on this quickstart's planner agent, and the session is still live. Every route runs this check, and the README lists it among the protections to keep if you fork the demo.